**Linking, refreshing, and reporting problems with cloud accounts**

A linked cloud account is an AWS account, Google Cloud project, or Azure subscription that an organization has linked in Anthropic's Verification Portal. The link is made in three stages. First you identify the account, next you grant verification access, and finally you verify.

After the account is linked, you can refresh it. A refresh does not always link a Claude Platform organization, and there is no single remedy for that result: the message that the portal displays determines what to do.

One such message reads “The Claude Platform organization on this account is already managed under another Verification Portal profile”. An administrator who sees it after clicking **Refresh** can sign in as an admin of the organization that the message refers to. Contacting Anthropic support is the alternative, which suits someone who can't sign in that way. A different message, “No Claude Platform organization was found for this account”, calls for another **Refresh** in a few minutes when the organization is newly created.

When a problem with a linked cloud account goes to Anthropic support or to your Anthropic account team, the request should state:

- the name of your organization
- the ID of the account
- the message that you got, quoted exactly

For the case above, the third item is the full sentence about the organization being “already managed under another Verification Portal profile”.